**What values can a user profile's enforcement status have in the Claude API?**

There are four: `unrestricted`, `pending`, `restricted` and `banned`. They appear in the `enforcement_status` field of the `BetaUserProfile` object returned by the beta `POST /v1/user_profiles` endpoint. A user profile is the record of an entity your platform serves through the Claude API, such as an end user of your product or a company you resell Claude access to.

Anthropic derives the value from the enforcement actions currently open on the profile (listed in `enforcement_actions`) and from any identity check under review. If the field is missing from your responses, look at your `anthropic-beta` header, because `enforcement_status` is absent under `user-profiles-2026-09-04` and earlier beta headers.